The `/screen` command, part of the equity-research plugin in Anthropic's anthropics/financial-services repository, directs Claude to a skill named `idea-generation`. Claude is told to load that skill and then run quantitative screens or thematic sweeps, with the aim of surfacing new investment ideas. The instruction in the command file is a single sentence:

```
Load the `idea-generation` skill and run quantitative screens or thematic sweeps to surface new investment ideas.
```

Both kinds of search, the quantitative screen and the thematic sweep, fall under this one command.